Kenji manages marketing for a language-learning company with customers on several continents. His overall search numbers moved this quarter, and a colleague has concluded that "French speakers lost interest" after glancing at the figures for Canada. Kenji doubts it and wants a careful breakdown. The gsc-device-country-segments skill addresses this case. It belongs to Google Search Console – Automations.app, a plugin of read-only skills listed in the Claude marketplace on claude.com. The skill compares Search Console performance by device, country and locale, and its description names two errors that it avoids. One is misreading traffic-mix shifts, which are changes in how traffic is divided among segments. The other is inferring language from country, which is exactly the leap that Kenji's colleague made from the Canadian figures.